**macOS 13.0: the minimum for Claude Code**

macOS 13.0 is the oldest macOS version that Claude Code supports. To see what a Mac is running, open the Apple menu and select About This Mac. On an earlier version, installation can fail with loader errors such as `dyld: Symbol not found` or `dyld: cannot load`, and the fix is to update macOS. Homebrew and other alternative install methods don't get around the requirement, because they download the same binary.